**Which market data providers can Claude connect to?**

*I manage a team of analysts who rely on FactSet and PitchBook. Is there something from Anthropic aimed at finance, and are those vendors included?*

Look at Claude for Financial Services, one of Claude's industry solutions. Both of your vendors are included. Its market data connectors cover FactSet, S&P Global, Moody's, Morningstar, PitchBook, LSEG, Aiera and Daloopa. A connector is an integration that links Claude to an external tool or data source. Beyond the connectors, Claude for Financial Services offers getting-started material, workflows, prompting strategies and skills. Skills are reusable instruction sets that teach Claude specialized workflows and domain expertise.